**What does the template in Anthropic's clinical-trial-protocol skill say about using a patient's existing chart for screening?**

Section 8.2, Safety and Other Assessments, of the template in the anthropics/healthcare repository sets a condition. It applies when an individual's medical chart, or results of diagnostic tests performed during regular medical care, will be used for screening or as part of trial data collection. In that case, Health Insurance Portability and Accountability Act (HIPAA) rules, other relevant federal or state laws, and local institutional requirements should be followed, as applicable. The protocol should also note in Section 8.2 which information is to be obtained through review of existing data.